**Checking what a role grants with the Claude API**

To learn which permissions an RBAC (role-based access control) Role grants, request the role's `/permissions` path in the Claude API. Two related requests cover the roles themselves: one lists all of them for the organization, and one fetches a role by its `rbac_role_id`.

```http
GET /v1/organizations/rbac_roles/{rbac_role_id}/permissions
GET /v1/organizations/rbac_roles
GET /v1/organizations/rbac_roles/{rbac_role_id}
```

From top to bottom, these beta endpoints are List RBAC Role Permissions, List RBAC Roles and Get RBAC Role.